Four steps lead from a Claude API stream to its final message in PHP. First an accumulator is created, then it receives each event, then the code confirms that the stream finished, and last the message is read out. The Anthropic PHP SDK names these steps `MessageAccumulator::forMessages()`, `accumulate($event)`, `isComplete()` and `message()`. The request uses named parameters, which need SDK v0.5.0+.

```php
use Anthropic\Lib\Streaming\MessageAccumulator;

$stream = $client->messages->createStream(
    model: 'claude-opus-5-6',
    maxTokens: 64000,
    messages: [['role' => 'user', 'content' => 'Write a haiku']],
);

$accumulator = MessageAccumulator::forMessages();
foreach ($stream as $event) {
    $accumulator->accumulate($event);
}
if (!$accumulator->isComplete()) {
    throw new RuntimeException('The stream ended early');
}
$message = $accumulator->message();
```